Edits to manual QA content in TestDino go through `create_manual_test_case`, `update_manual_test_case`, or `create_manual_test_suite`, but they are the final step of the preferred order. Before them, existing cases are inspected with `list_manual_test_cases` or `get_manual_test_case`. Earlier still, when a destination suite has to be found, `list_manual_test_suites` locates it. This sequence, which follows once the `projectId` is known, comes from the TestDino plugin's testdino-manual-tests skill.